Asking a Claude Managed Agents stream to preview any event type besides `agent.message` or `agent.thinking` gets the request rejected with a 400, and so does sending over 100 values. The error names `event_deltas`, the parameter that selects which event types receive live previews. The fix is to keep to the two accepted types and stay within the limit. A valid request with the Python SDK looks like this:

```python
stream = client.beta.sessions.events.stream(
    session_id=session.id,
    event_deltas=["agent.message"],
)
```